If Claude Code opens in the classic renderer although your saved `tui` setting asks for fullscreen rendering, one possible cause is a failed fullscreen start on this machine. Such a failure leads Claude Code to switch the research preview mode off and disregard the setting. The control it keeps respecting in this state is the environment variable `CLAUDE_CODE_NO_FLICKER`: launching with `CLAUDE_CODE_NO_FLICKER=1 claude` selects fullscreen ahead of the failed-start rule.